**The Statsig connector for Claude: an overview**

Statsig has a plugin listed on the Claude marketplace, at claude.com/marketplace/plugins/statsig. The plugin is a connector, meaning that it links Claude to a user's Statsig project so that the project can be examined and managed from a conversation with Claude. Its marketplace listing sums up the purpose in one line: "Explore experiments, inspect feature flags, and manage Statsig project configuration from Claude."

Four kinds of Statsig resource are named as things the connector can inspect: feature flags, experiments, dynamic configs, and metrics. Around those four, the listing describes three activities. A user can locate a resource by its name. A user can review targeting and configuration history. And a user can retrieve experiment results, with the qualification that these are the results that are available.

The connector's reach does not stop at those four resource types. According to the listing, users can also discover additional supported operations covering dashboards, layers, segments, Parameter Stores, and other Statsig products. The wording is about discovery of supported operations, so the listing names these product areas without spelling out each operation.

Taken together, the description has three parts that match the one-line summary: exploring experiments and their results, inspecting flags and related configuration, and managing the configuration of the Statsig project itself, all from within Claude.